Looking back on today's lesson and preparing tomorrow's is a daily routine that Claude for Teachers can support, with the teacher choosing the schedule. Claude Academy demonstrates this workflow through the example of an elementary school teacher. Educators who want to see the routine carried out can open the tutorial "Claude for Teachers in action" in the Claude for K-12 collection.